# Briefing: when to use the SAST Evaluation Tool and what it needs

**What is it?** The SAST Evaluation Tool lives in the `claudecode/evals` directory of anthropics/claude-code-security-review, a GitHub repository from Anthropic. It evaluates that repository's SAST tool, where SAST means Static Application Security Testing, and it works on individual GitHub pull requests (PRs).

**What does it run?** It runs the Claude Code Security Reviewer, the repository's GitHub Action for finding security vulnerabilities in code changes with Claude. Any GitHub PR can be the target, and the aim is to analyze the security findings that come back. The repository's main README recommends the Claude Security plugin's GitHub Action instead of this action.

**When is it useful?** Three situations are named in the evaluation tool's README:

- A team wants to test the tool on specific PRs.
- A team wants to evaluate its performance and accuracy.
- Someone needs to debug a security analysis issue.

**What has to be in place first?**

| Item | Status | Stated reason |
|---|---|---|
| Python 3.9+ | Required | None stated |
| Git 2.20+ | Required | Worktree support |
| GitHub CLI (`gh`) | Required | API access |
| `ANTHROPIC_API_KEY` | Required | Claude API access |
| `GITHUB_TOKEN` | Recommended | GitHub API rate limits |

The last two rows are environment variables, and they differ in status. Claude API access depends on `ANTHROPIC_API_KEY`, whereas `GITHUB_TOKEN` is only a recommendation tied to GitHub's API rate limits.